**Q: Headers for Create Workspace via claude.googleapis.com?**

The reference example for creating a Workspace with the Claude API on Google Cloud, Anthropic managed, sends three:

```bash
-H 'Content-Type: application/json' \
-H 'anthropic-version: 2026-10-21' \
-H "Authorization: Bearer $(gcloud auth application-default print-access-token)"
```

`Content-Type: application/json` describes the JSON request body. The `anthropic-version` header is set to `2026-10-21`, the same value used in the direct Claude API and Claude Platform on AWS examples for this beta endpoint. `Authorization` carries a bearer token produced by `gcloud auth application-default print-access-token`. The example includes no `anthropic-beta` header; you would need one, containing `efs-2026-10-01`, if your body set the optional `inference_data_privacy` field.